**Who the covered-model retention change applies to**

Anthropic's covered-model retention policy (30-day retention of prompts and outputs for Mythos-class models and similarly capable future models that Anthropic designates, effective June 9, 2026) changes things only for certain organizations with zero data retention (ZDR). These are organizations that have set up ZDR workspaces in Claude Console, use Claude Code with ZDR in Claude Enterprise, or access Claude through AWS Bedrock, Google Cloud Agent Platform, or Microsoft Foundry with ZDR. Every other organization sees no change and has nothing to configure.